**Taking a Zoom skill from topic to checked draft with Claude**

A contributor working with Claude or another AI assistant begins by gathering material, with a prompt such as this one:

```
Research the official Zoom documentation for [topic].
Check the developer forum for common issues.
Find working code examples.
```

Next comes a draft built on the SKILL.md template, with practical code and notes on limitations and gotchas. The last step checks the content against official Zoom docs, confirms the code's syntax and tests the links. These are the Research, Drafting and Validation phases recommended by the contribution guide of the partner-built Zoom plugin in anthropics/knowledge-work-plugins.